**How do I show users a readable version of Claude's reasoning?**

*And can I style progress updates differently from the reasoning itself?*

Set `display` to `"summarized"` in the `thinking` field of your Claude Messages API request. No beta header is involved.

```json
{"thinking": {"type": "adaptive", "display": "summarized"}}
```

With this value, reasoning blocks carry summary text, and progress update blocks carry summary text too.

That answers the second part in the negative: under `"summarized"`, nothing marks a progress update as different from reasoning, so you have no signal to style on. If the updates are what you mainly want to surface, consider `"updates"`, which leaves reasoning blocks empty and fills only the progress update blocks. That value requires the `thinking-display-updates-2026-08-18` beta header.